Token counts barely drop after each summary in a bug-triage assistant, and the team is puzzled. Users paste long stack traces, and the code spares the newest twelve exchanges from summarization so that no error text gets reworded.

This is the expected trade-off of keep-tail compaction, the beta Claude API technique (header `compact-2026-09-04`, on supported models such as `claude-opus-5-6`) that summarizes older turns and sends recent ones after the summary word for word. The kept turns return to Claude at their full length. Every extra turn kept therefore reduces the room that the compaction frees, and twelve turns of pasted traces take up as much space afterward as they did before.

The fix is in the application's own cut point, since no parameter sets what is kept. Moving the cut later in the history puts more messages into the compaction request and leaves a shorter tail.